**I assumed `cma-dispatcher` always suspends a sandbox by scaling replicas to zero, but my Sandboxes show an operating mode instead. Which is right?**

Both are, depending on the Kubernetes Agent Sandbox API version that `cma-dispatcher` uses. The dispatcher suspends a CMA session's Sandbox after its `worker` container exits while the session is still alive, and the field it changes is set by the version:

| API version | field | suspended | running |
|---|---|---|---|
| `v1beta1` | `spec.operatingMode` | `Suspended` | `Running` |
| `v1alpha1` | `spec.replicas` | `0` | `1` |

Replica scaling is therefore the `v1alpha1` mechanism. If you see `spec.operatingMode`, your dispatcher is working at `v1beta1`. In either case a suspend deletes the pod and keeps the volume.